**Q: MCP event webhooks: custom signing scheme, or something standard?**

Standard. SEP-3415, the MCP Events Extension (created 2026-10-05, Final), has webhook deliveries follow the Standard Webhooks signature scheme. Each POST from the MCP server carries three headers from it: `webhook-id`, `webhook-timestamp` and `webhook-signature`.

The signed string is the `webhook-id` value, a dot, the `webhook-timestamp` value, another dot, and then the body. The server computes HMAC-SHA256 over that string with the subscription's secret, encodes the result in base64, and prefixes it with `v1,`:

```
webhook-id: msg_2KWPBgLlAfxdpx2AI54pPJ85f4W
webhook-timestamp: 1739980800
webhook-signature: v1,<base64 HMAC-SHA256(secret, "msg_2KWPBgLlAfxdpx2AI54pPJ85f4W.1739980800." + body)>
```

The secret is the one that the client supplied when subscribing. Your receiver MUST verify the signature before it processes the delivery.